**I normally trim whitespace from incoming strings. Should I do that to `old_str` and `new_str` from Claude's text editor tool?**

Leave them as sent. In a `str_replace` command, `old_str` is the text to replace and must match exactly, including whitespace and indentation, while `new_str` is what takes its place. Anthropic's syntax-error example with `claude-opus-5-6` and the `text_editor_20250728` tool shows the leading spaces as part of the input:

```json
{
  "command": "str_replace",
  "path": "primes.py",
  "old_str": "    for num in range(2, limit + 1)",
  "new_str": "    for num in range(2, limit + 1):"
}
```

Both strings keep the line's four-space indentation, and the only difference is the trailing colon. Before writing, confirm that `old_str` matches exactly one location in the file.